`error.message` and `event.name` are what a client logs when Claude Managed Agents (beta) refuses a `user.custom_tool_result` with a 400. The refusal can happen when the answer comes after the server archived the thread that made the call, so a client following dynamic workflow runs records it and proceeds to the next event. In Python, `event` is the `agent.custom_tool_use` call and `result` is the tool's text:

```python
try:
    client.beta.sessions.events.send(
        session.id,
        events=[{
            "type": "user.custom_tool_result",
            "custom_tool_use_id": event.id,
            "content": [{"type": "text", "text": result}],
        }],
    )
except anthropic.BadRequestError as error:
    print(f"Answer to {event.name} refused: {error.message}")
```